The "Exploring AI's Impact on Your Curriculum" exercise in Claude Academy's teaching AI Fluency course begins with a setup stage. The educator starts a conversation with Claude, or continues one from previous lessons, and provides the transcripts from the course. Next the educator shares their teaching and disciplinary context and explains that they are analyzing AI's impact on their specific discipline. Finally, they tell Claude that they will be creating a position paper articulating their perspective on these changes.